**Mapping keys to data types in a customer-owned bucket**

*Q: I'm drawing an architecture diagram for a Claude Platform workspace with customer-owned storage and a customer-managed key. Which key do I draw on which kind of object?*

It varies by data type. The two keys involved are your customer-managed key (CMEK), which is attached to the workspace, and your bucket's key, which encrypts the bucket.

- **Sealed Safety Data** gets both. Anthropic encrypts the content under the customer-managed key before writing it, and your storage service then encrypts the stored object again under the bucket's key.
- **Transcripts and Safety Cases** get one. Only the bucket's key encrypts them.

So the customer-managed key belongs on Sealed Safety Data in your diagram, and the bucket's key belongs on all three.